**What does the atlasFindings plugin on the Claude marketplace actually do?**

atlasFindings is a plugin for working with data in eSentire Atlas. Its Claude marketplace listing, at claude.com/marketplace/plugins/atlasfindings, sums up the purpose as "Search, investigate, and act on Atlas data." The longer description names three activities across a user's eSentire Atlas environment: investigating findings, querying assets and acting on tickets. Its tool names follow the same lines, with `get_finding` on the findings side, `list_assets` for assets and `update_ticket` for tickets. The listing page carries an "Add to Claude" link.